**Generating a `CLAUDE.md` summary of a project**

A written summary of a repository's build commands, architecture and conventions doesn't have to be put together by hand. Claude Code, Anthropic's coding agent, can scan the project and record those three things in a `CLAUDE.md` file. A developer who has just started in an unfamiliar repository gets this file by running one command in the session, `/init`.